Marisol runs the platform team at a logistics company. She keeps a spreadsheet of how much Claude traffic the company is allowed per minute, and she updates it by hand whenever someone remembers to tell her that a number changed. She wants a script to read the real figures instead.

The Claude API has an endpoint for this job: List Organization Rate Limits, part of the beta organization API. A `GET` request to `/v1/organizations/rate_limits` lists the Messages API rate limits for her organization:

```bash
curl https://api.anthropic.com/v1/organizations/rate_limits \
    -H 'anthropic-version: 2026-10-21' \
    -H "Authorization: Bearer $ANTHROPIC_API_KEY"
```

The reply holds a `data` array with one entry per rate-limit group, such as a model family or the web search tool. Because she passes no `limit`, every matching entry arrives in a single page, ready to replace the spreadsheet.